The private-equity vertical plugin of Claude for Financial Services adds sourcing, screening, diligence checklists, IC (investment committee) memos and portfolio monitoring. Two other verticals in the same anthropics/financial-services repository cover back-office work. The fund-admin plugin adds GL (general ledger) recon, break tracing, accruals, roll-forwards, variance commentary and NAV (net asset value) tie-out, while the operations plugin adds KYC (know your customer) document parsing and rules-grid evaluation.